Six details identify each retrieved article in the output of the Claude and MongoDB RAG tutorial from the Claude Cookbook, dated March 6, 2024. In order, they are the Title, Company Name, Company URL, Date Published, Article URL and Description, and every article gets its own line. One sample entry has the title "3 Tech Stocks I Love Right Now", the company name 10Clouds and the publication date 2023-04-02 11:30:00. The Python notebook prints these lines under the label "Source Information:", and the variable that holds them is `source_information`.

```python
print(f"\\nSource Information: \\n{source_information}")
```